The issuer URL identifies your organization in every grant (the short-lived JWT that Anthropic signs) under workload authorization grants, a by-request Claude Managed Agents beta on the Claude API. You find it in the `auth` object of the response after creating a `wag` credential:

```json
{
  "type": "wag",
  "mcp_server_url": "https://mcp.example.com/mcp",
  "aud_tenant": null,
  "scope": "tickets:read",
  "issuer": "https://identity.anthropic.com/issuers/iss_abcdefghijklmnopqrstuv"
}
```

It doesn't open in a browser. Your `wag` credentials all share this one value.